Who fetches the challenge, calls Apple's `DCAppAttestService` and renews the token after it expires? Not the app developer. Those steps begin the first time an app uses Claude on a given device: a challenge comes from Anthropic, the device is attested, and the verified result is exchanged for an access token. Later renewals happen the same hands-off way. All of it is built into the `.appAttest` authentication mode of the beta Swift package Claude for Foundation Models, which needs a physical device.

```swift
ClaudeLanguageModel(
  name: .opus5_5,
  auth: .appAttest(clientID: "clid_...")
)
```